A structure of enablement and governance around the tools, rather than access alone, is what Bain & Company points to when it advises clients on their deployments. The example is the firm's own. Onboarding materials, trainings, webinars and expert support went to employees, while ongoing surveys let the firm follow user experience and feedback. These measures accompanied Bain's rollout of Anthropic's Claude to its 19,000 employees.